**One teammate wants SigV4 for our sandbox worker on AWS, and another wants an API key. Are both legitimate?**

Both are supported. On Claude Platform on AWS, a self-hosted worker for Claude Managed Agents (beta), meaning the process that runs the agent's tool calls on your infrastructure, can authenticate with AWS IAM (SigV4) or with an API key generated in the AWS Console. Note where that key comes from: an environment key generated in the Claude Console won't work on this platform.

For permissions, attach the `AnthropicSelfHostedEnvironmentAccess` managed policy to the IAM principal that the worker runs as. That principal also needs `sts:GetWebIdentityToken` and `sts:TagGetWebIdentityToken`, granted in a policy of your own.